The crossword hint feature of a puzzle app ends every request by putting a few words in Claude's mouth: a final `assistant` message that reads "One hint:". After the developer points the app at Claude Opus 5.6 (`claude-opus-5-6`), each call returns a 400 error.

That closing message is a prefill, meaning text in an `assistant` message placed last in `messages`. Support for it in the Claude Messages API depends on the model. Claude 4.5 and earlier models accept a prefill unless they are retired on the platform in use, in which case every request to them fails. All other models, Claude Opus 5.6 among them, reject it with a 400 error.

To stay on Claude Opus 5.6, the developer removes the `assistant` message so that `messages` ends with a `user` message, describes the hint format in the `system` field, and checks the returned text in code.